**A walkthrough of four coding notebooks for Claude Managed Agents**

This walkthrough visits four notebooks in Anthropic's claude-cookbooks repository that set an agent to work on code. They run on Claude Managed Agents, Anthropic's hosted runtime for stateful, tool-using agents, and each uses a fixture (sample input) with a problem planted on purpose.

1. **Fix failing tests.** `CMA_iterate_fix_failing_tests.py` teaches a do → observe → fix loop in about 2 minutes. The `iterate/` directory holds `calc.py`, with three planted bugs, and its test file. Watch for the linked failures: one is downstream of another, so a careful agent that fixes the root cause sees a second test pass with no further edit.

2. **Read an unfamiliar repository.** `CMA_explore_unfamiliar_codebase.py` has no checked-in directory. Its repository comes from `utilities.make_unfamiliar_repo_zip()`, which generates it in memory and is easier to read than stub files would be. The trap is `ARCHITECTURE.md`, which still describes an old monolithic layout while the real code is microservices.

3. **Take an issue to a merged pull request.** `CMA_orchestrate_issue_to_pr.py` runs about 5 minutes against `orchestrate/`: a mock `gh` script persisting state in `.gh-state/`, an `issue_42.json` describing a vague Unicode bug, and a small `src/` and `tests/` repository. A continuous integration (CI) failure arrives mid-flight, and a review bot's docstring nit has to be addressed before merging.

4. **Review a pull request.** `CMA_review_pull_requests.ipynb` takes about 10 minutes. In `pr_review/`, `tinyshop/` is a small shop service with tests, and `patches/postage_quote.patch` adds a shipping quote button to the order page along with a bug that its own tests miss. Three prompts cover the work: `prompts/find.md`, `prove.md` and `patch.md`. The notebook `claude_agent_sdk/pr_review_crew/pr_review_crew.ipynb` reads the same directory and follows the same pull request.